Whether you build on the Claude API, Claude Platform on AWS, or Claude Models on Google Cloud (Anthropic managed), connecting a Claude Managed Agents agent to GitHub repositories for cloning, reading and creating pull requests is available, and it is in beta on all three. The beta header that goes with this feature is `managed-agents-2026-04-01`.